**Q: We're due to swap the API token that our self-hosted Agent Proxy sends through a secret reference. What order should the steps go in?**

A secret reference is the `secret:<id>` credential on claude.ai whose value lives on the proxy's side, so the new token is stored there. Follow this order:

1. Store the new value the same way you stored the first one at setup.
2. Make sure the proxy uses it. A `file:` value needs no restart, though in a pod the file changes after a delay. An `env:` value needs a restart, and a cloud secret manager value needs a 5-minute wait.
3. Repeat the session test: from a new session on a runner, request a read-only path that answers 401 without the token, and expect 200.
4. Revoke the old token.
5. Test once more.